A migration assistant for a school's old website needs three inputs: a spreadsheet of page redirects, the site's code repository, and lessons learned from earlier migrations. The developer has been cramming all of it into one giant opening message.

Claude Managed Agents (beta) provisions a container per session as the agent's workspace, and outside material reaches the agent as resources. The spreadsheet becomes an uploaded file and the code becomes an attached repository. The lessons belong in a memory store, which is persistent memory across sessions, attached as a session resource of type `memory_store`.

The beta headers differ by call. Attaching the store is a session call and uses `managed-agents-2026-04-01`, while `client.beta.memory_stores.*` calls use `agent-memory-2026-07-22`, and the SDK sets both automatically. The Files API is out of beta and needs no beta header for the upload.